**Q: I've always written pixel values straight into specs and left the obvious stuff for developers to work out. Does Anthropic's design-handoff skill back that approach?**

It takes the opposite position on both habits. The `design-handoff` skill, in the design plugin of Anthropic's anthropics/knowledge-work-plugins repository, opens its principles with "Don't assume" and explains: "If it's not specified, the developer will guess. Specify everything." Its second principle is "Use tokens, not values". A token is a named design value, and the skill's example is to reference `spacing-md` rather than `16px`. Values still have a place, since the skill's output template includes a Design Tokens Used table that pairs each token with its value and usage.